Claude Sonnet 5.5 and Claude Opus 5.5 keep a one-to-two ratio across their list prices per million tokens. Input is $2 USD against $4 USD, and output is $10 USD against $20 USD. Prompt caching follows the same ratio: a 5-minute cache write is $2.50 USD against $5 USD, a 1-hour cache write is $4 USD against $8 USD, and a cache read is $0.10 USD against $0.20 USD. The price of a cache read differs by model, so neither figure applies to every Claude model.